After buying a smaller rival, a fitness-coaching app company inherits a Google Cloud project that calls Claude and is still tied to the rival's Anthropic organization. An engineer searches the Verification Portal for a way to detach it, then considers adding it to the buyer's organization as well so that both are covered.

Neither is possible from the customer's side. The project is a linked cloud account, an AWS account, Google Cloud project, or Azure subscription that an organization has proved it administers so that its Anthropic programs can apply there. An account can be linked to just one organization at a time, which rules out the double link. Unlinking an account, or moving it to another organization, is something only Anthropic can do. The engineer has to ask Anthropic to move the project to the buyer's organization.